# Troubleshooting: "Authentication failed" and "invalid audience" when publishing to the MCP Registry

These two errors can appear in a GitHub Actions workflow that publishes a server to the MCP Registry (in preview) using the `mcp-publisher` binary. They have different causes and different fixes.

## "Authentication failed"

Where to look depends on how the workflow logs in.

- **OIDC authentication**, the recommended method, needs no dedicated secret, but the job must be granted the `id-token: write` permission. Make sure this block is present:

```yaml
    permissions:
      id-token: write # Required for OIDC authentication
      contents: read
```

- **Secret-based authentication** calls for checking the secrets. GitHub PAT authentication uses `MCP_GITHUB_TOKEN`, which holds a GitHub Personal Access Token. DNS authentication uses `MCP_PRIVATE_KEY`, which holds your Ed25519 private key.

## "invalid audience"

This message points to the tool's age: the `mcp-publisher` binary that the workflow downloaded is older than this registry deployment accepts.

The example workflows choose the binary's release through an environment variable:

```yaml
    env:
      MCP_PUBLISHER_VERSION: v1.8.1
```

Change `MCP_PUBLISHER_VERSION` to a release that is compatible with the registry, then run the workflow again. Pick the release tag deliberately. Do not replace the pin with the mutable `releases/latest` URL; the examples pin a specific release and verify its Sigstore bundle before extracting the binary.

## Telling them apart

With "Authentication failed", inspect permissions or secrets. With "invalid audience", upgrade the pinned `mcp-publisher` release.